**`span.outcome_evaluation_end` event (Claude Managed Agents, beta)**

`span.outcome_evaluation_end` is emitted when an outcome evaluation cycle completes in the Claude API's Managed Agents beta. Its fields include:

- `result`: the verdict.
- `explanation`: human-readable text about the verdict; for `needs_revision`, which criteria failed and why.
- `iteration`: the 0-indexed cycle, matching the start event.
- `outcome_id`: the outcome that was evaluated.
- `outcome_evaluation_start_id`: the id of the corresponding `span.outcome_evaluation_start` event.
- `usage`: token usage summed across all grader model requests in the cycle.